**Identifying an older seat-based Claude Enterprise plan**

To find out whether a Claude Enterprise organization is on an older seat-based plan, look at the seat types listed in Organization settings > Members. Such plans predate the move to usage-based billing, and their seat types can't be obtained under a new Enterprise contract. A company that recently signed a new contract is therefore not on one. The two legacy seat types that mark a seat-based plan are named Standard and Premium, and only organizations provisioned with them before that billing transition have them.